"Sensible defaults + presets" is one of the core requirements in the `playground` skill of Anthropic's claude-plugins-official repository. The defaults must make a playground, the skill's single-file HTML explorer, look good on first load. Each playground also includes 3-5 named presets, and selecting one snaps all controls to a cohesive combination. Omitting defaults and presets is listed as a common mistake, because the playground then starts empty or broken.